**Confirming scopes before implementing a CRC call**

Before implementing a call to the Zoom Conference Room Connector API, a developer needs the exact scopes for that particular operation. The Zoom plugin in Anthropic's knowledge-work-plugins repository explains why a check is needed: each operation defines its own scopes, and the names are often granular ones. The place that the plugin's `crc.md` reference recommends looking is the operation's own page on the Zoom API Hub.